Watching only per-plugin events on the Compliance API Activity Feed leaves a gap when tracking who can use Claude Enterprise plugins. Plugins that inherit their marketplace's default installation setting get a new organization-wide value whenever that default is changed, and none of them receives an event of its own. The change is logged once, for the marketplace, under the name `marketplace_updated`.